Save refusal on the Security posture page in claude.ai protects hidden comments. A comment is the written answer saved with an attestation about a security control. When data-handling settings start preventing an organization from saving comments, earlier ones stay stored but the page hides them. If someone then attests again to a control that has such a comment, the page usually refuses to save. The refusal is not guaranteed, and a save that goes through can delete the comment.